**Q: I get Producer and Grader in theory. In an app that turns part photos into 3D models with Claude, which piece is which?**

Take the "Image to CAD" app, where a user drops in an image of a metal part and receives a STEP file, an industry standard for 3D models. It follows the evaluator-optimizer pattern, in which a Producer creates output and a Grader evaluates it.

The Producer is Claude using the CadQuery library to model and render the part. The grading step is also Claude, this time asked to compare the rendering against the user's original image. If that comparison turns up issues, they get fixed and the cycle repeats until the output is accepted.